A head of support suspects that complaints about one product are rising, but the evidence is scattered through thousands of free-text messages. The product team wants patterns and is not persuaded by anecdotes.

Kodif's customer support platform uses Claude in Amazon Bedrock to turn unstructured support data, such as the text of tickets, into actionable business intelligence. According to Anthropic's Kodif case study, Claude analyzes ticket content to do three things: identify trends, group similar issues into buckets, and surface emerging problems.

Support leaders use this output to understand real-time patterns and to share insights with other departments, which links customer issues to broader business decisions. Tickets become a view into operational, product, and business challenges that need attention. For this head of support, grouped issues and trends are what she could bring to the product team.